**How much `max_tokens` does a Claude structured output need?**

*My JSON keeps getting chopped off. I sized the limit to the JSON I expect, and I assumed thinking didn't count. What am I missing?*

Thinking does count. Thinking tokens are charged against `max_tokens`, and many Claude models have thinking on by default. Output that the response never returns to you can also use up the limit.

Retry the Claude API request with a higher value. Allow roughly twice the output you expect, with thinking included in that estimate. The parameter's spelling varies by SDK language:

- `max_tokens` is the base name, as used in Python.
- `maxTokens` is used in Java and PHP.
- `MaxTokens` is used in C# and Go.